A model's default for old thinking doesn't always suit the application. A long chat on Claude Mythos 5 may need the context space that retained thinking blocks occupy, while a workflow on a Sonnet model older than Claude Sonnet 4.6 may want earlier thinking preserved instead of stripped. Both cases call for overriding the default on the Claude API, and the feature for doing so is thinking block clearing.